**Where can I actually run the Claude Security plugin? I'm on Pro personally, but my team goes through Amazon Bedrock.**

Both setups are supported. According to Anthropic's Nov 24, 2026 changelog entry, the Claude Security plugin for Claude Code runs on a paid plan, the Claude API, Amazon Bedrock, Google Cloud's Agent Platform, or Microsoft Foundry.

Pro has one extra step: turn on dynamic workflows in `/config` before you use the plugin. Note also that the beta pull request review has a narrower rule. It runs through the plugin's GitHub Action, which needs Claude API access or a third-party provider and can't sign in with a Claude subscription.